Omni Analytics, an AI analytics platform in the Claude Marketplace, says that connecting to Omni brings the metrics, context and permissions managed by an organization's data team directly into Claude. According to its listing, the organization's Omni semantic model then becomes Claude's knowledge of that organization's data. The stated purpose is to enable secure, governed and consistent analytics workflows across the organization.